A gym franchise's developer added an alert for any membership-system rule that stops restricting request methods for Claude in Slack. It now fires on every single edit, including edits to tightly limited rules.

The alert watches `methods` in Claude Tag's Activity Feed rule events, `ccr_agent_proxy_rule_created` and `ccr_agent_proxy_rule_updated`. That field holds a domain entry's methods, and an empty value normally means that the entry matches all of them. There is a second cause. If the organization uses a customer-managed encryption key, or couldn't be checked for one, `methods` is empty whatever the change was, as are fields such as `hosts` and `updated_fields`. The IDs remain.

An alert that fires constantly, on events whose `hosts` are also empty, fits that second cause. Confirm by reading the domain entry through the Claude Tag API, which is in beta for Claude Enterprise organizations only.